**Rollout runbook: adding a task budget to a test-writing agent**

Use this runbook when an agent on the Claude API, such as one that writes unit tests for a repository, is about to receive a task budget. A task budget is a token allowance that the model can see and pace itself against.

**Gate 1: eligibility.** Task budgets are in beta, and some current Claude models do not support them. Confirm the model before writing integration code. The feature also has a streaming requirement, so check how the agent sends its requests.

**Gate 2: baseline.** Run representative tasks with no budget and record the tokens spent on each. Take the 99th percentile of those totals as the first value to try. Compare it with the documented floor, since any budget under the floor is rejected.

**Gate 3: placement.** Send the budget on the task's first request and leave it alone afterward. Adjusting it partway through invalidates the prompt cache, so trial a new value on a fresh task.

**Gate 4: tuning.** Test values above or below the starting point on the eval, one change at a time. Anthropic's coding measurements give the expected direction: pass rate slipped by a few points while cost per task fell proportionally much further. Those figures are directional and differ by model. Each tighter setting costs more pass rate than the last, and a very tight one can lead to behavior that resembles a refusal.

**Gate 5: adherence.** Compare actual token use with the budget across the sample. The budget steers the model and does not cut it off, so staying within it cannot be assumed. A hard stop in dollars is a different feature, the session budget in Managed Agents.